**Q: pytest on the claude-quickstarts computer-use-demo isn't running any of the async tests, and it doesn't complain either. I have `PYTEST_DISABLE_PLUGIN_AUTOLOAD` set in my shell. Is that the culprit?**

Yes, that matches a warning in the `verify` skill of Anthropic's computer-use-demo. When `PYTEST_DISABLE_PLUGIN_AUTOLOAD` is set in the shell, `pytest` silently skips every async test. The skill gives two fixes: run pytest with `-p pytest_asyncio`, or unset the variable.

```sh
pytest -p pytest_asyncio
```

The same skill regards `pytest` as CI's job rather than evidence that a change works, and it verifies changes by driving the Streamlit UI in the container with Playwright.